An IT administrator has a freshly started proxy VM for Claude Code self-hosted runners. Sessions will call several services, and one internal service uses a certificate signed by the company's own authority. She also loosened the outbound allowlist while installing things.

Checking a new self-hosted Agent Proxy (public beta) includes the hosts that sessions call. Every one of them must answer the proxy's VM with an HTTP status and without a TLS error. The internal service has a private certificate authority (CA), so she trusts that CA on the VM.

Two cleanup jobs follow. Because she uses an outbound allowlist, she closes any egress that was opened only for setup. She also notes when the Agent Proxy key and the certificates expire.